Impatient with a bulk job that writes wine tasting notes, a developer at a wine club adds two options from the club's chat assistant. One makes replies arrive sooner, and the other hands a request to a backup on the server side. Both produce validation errors.

Neither option works in the Message Batches API, Claude Platform's asynchronous route for large volumes of Messages requests. The `speed` parameter is Fast mode, which tunes synchronous latency, the wait on a live call. Batch processing is asynchronous, so that tuning has no bearing on it, and the parameter is rejected. The `fallbacks` parameter is server-side fallback. It does not apply to batches and is rejected too.

The developer removes `speed` and `fallbacks` from the batched requests. Batches are already processed as fast as possible, and most complete within 1 hour.